SEP-3392 (Final, created 2026-09-25) is an update to the Model Context Protocol (MCP) extension lifecycle that SEP-2133 originally defined. It introduces the Experimental, Beta and Stable stages, plus promotion into the core specification. Its scope has a limit: the way extensions are negotiated stays the same. As a Final SEP it is a historical record of the accepted design, and the current MCP specification and changelog hold the authoritative requirements.